**Exercises: which tool calls and text survive a takeover?**

These exercises concern Resumable Messages, a beta feature of the Claude API (header `resumption-2026-10-08`). When a model refuses, another model may take over the turn, and a `fallback` block in the `assistant` message marks the handover.

**Exercise 1.** An inventory agent on `claude-opus-5` is refused. Its `assistant` message holds a complete tool call to reorder stock, with no result, and then a `fallback` block. Should the application place the order?

*Solution.* No. The Claude API skips each tool call that lacks a result and precedes a `fallback` block in the same `assistant` message. Both conditions hold here, and a skipped call must not be run.

**Exercise 2.** The reorder call won't be run. Can it be dropped from `messages`?

*Solution.* It stays. The block is complete, so it is sent back unchanged.

**Exercise 3.** Earlier in the same refused output, a tool call has its result. Does the skipping rule cover it?

*Solution.* It doesn't, because the rule applies only to calls with no result.

**Exercise 4.** The refused output has a note, then a tool result, then a closing paragraph. What text does the new model see?

*Solution.* It sees the note, since a tool result comes after it. The closing paragraph has no tool result after it, so the new model starts that text again after the `fallback` block.

**Exercise 5.** Do any answers change if the handover came from server-side fallback instead of a retry with `resumption.token`?

*Solution.* None change. The same `fallback` block rules govern a server-side fallback and a token retry in which the other model takes over the turn.